A coding bootcamp instructor is setting a video chat project. Her students use different front-end tools, and she wants to hand each one a matching starter from Zoom.

The framework-integrations guide in the Zoom plugin for Claude (anthropics/knowledge-work-plugins) lists Zoom's official Video SDK sample repositories by framework, all under github.com/zoom. Students writing vanilla JavaScript or TypeScript get `videosdk-web-sample`, on branch `master`. React students get `videosdk-react`, on `main`. Vue and Nuxt students share `videosdk-vue-nuxt-quickstart`, also on `main`.

Next.js students need the most care. They all use `videosdk-nextjs-quickstart`, but the branch depends on the router: `app-router` for the App Router and `pages-router` for the Pages Router.